# What an MCP server owes a machine client

The OAuth Client Credentials extension to the Model Context Protocol (MCP), identified as `io.modelcontextprotocol/oauth-client-credentials`, lets an automated system reach an MCP server without interactive user authorization. The client proves its own identity to an authorization server, receives an access token, and sends that token to the MCP server as a Bearer token in the `Authorization` header. A server that accepts such tokens has two obligations and one recommended practice.

The first obligation is validation. On each request, the server validates the access token and also the token's audience. The check is repeated for every request.

The second obligation concerns scopes. A valid token with the right audience is not enough by itself: the server must also make sure that the token includes the scopes required for the operation being requested.

The recommended practice is advertisement. A server can list the extension in its `server/discover` response, under `result.capabilities.extensions`, with an empty object as the value. Doing so is optional, but it is recommended for discoverability:

```jsonc
{
  "jsonrpc": "2.0",
  "id": 1,
  "result": {
    // Other fields...
    "capabilities": {
      "extensions": {
        "io.modelcontextprotocol/oauth-client-credentials": {},
      },
    },
  },
}
```

On the other side of the connection, the official MCP SDKs for TypeScript and Python include client credentials authentication as a built-in feature. Each of them acquires the token and refreshes it automatically, which matters because client credentials tokens typically have shorter lifetimes than user-delegated tokens. Support for the extension varies by client, and MCP extensions are opt-in and never active by default.